**Where to find complete Claude Code channel code**

If you're building a Claude Code channel, an MCP server that bridges an external system and a session, you may want to read finished servers that show pairing flows, reply tools and file attachments in full. Working implementations of that kind are published on GitHub, in the `anthropics/claude-plugins-official` repository, under its `external_plugins` directory. Before running a channel, note that the feature is a research preview and that a Team or Enterprise organization needs to turn it on explicitly.